**Importing `ToolError` for a bounds check**

`ToolError` comes from `anthropic.tools` in Anthropic's Python SDK and from `@anthropic-ai/sdk/helpers/beta/toolsets` in the TypeScript SDK. In a driver for the beta computer toolset, raise it (throw it in TypeScript) to refuse a call, including one whose point falls beyond the screenshot's edges. Don't nudge the point back into range: the click would land on a spot Claude never picked.

```python
from anthropic.tools import ToolError

x, y = coordinate
width, height = 1280, 720  # screenshot size
if not (0 <= x < width and 0 <= y < height):
    raise ToolError(f"[{x}, {y}] is outside the {width}x{height} screenshot")
```

Claude reads the message and can send a corrected call.